A solo game developer uses Claude Code on a Claude subscription and often pauses for half an hour between prompts. Early in the month her context stayed cached across those breaks. After she used up her plan's included usage and began spending usage credits, it stopped lasting that long.

Within a subscription's included usage, Claude Code gives the 1-hour prompt cache TTL (the time a cache entry lives) to her own turns, and to some of the helper requests made beside them, without `ENABLE_PROMPT_CACHING_1H` being set. Once she draws on usage credits, Claude Code drops those turns to the 5-minute TTL.

To keep the longer cache on the main conversation while using credits, she sets the `promptCacheTtl` setting to `1h`. Cache writes at the 1-hour TTL are billed at a higher rate than 5-minute writes.